An insurance-claim summarizer's eval needs roughly an hour, yet its background run during `/claude-api hillclimb` ended around the halfway mark. That flow tunes a Claude-powered app against a fixed eval, round by round. The launch had set `run_in_background: true` and nothing else.

The missing piece is `timeout`. A background `Bash` command without one may be stopped after 30 minutes. The call should carry a `timeout` long enough to cover the whole run, normally at most 7200000 ms. For this one-hour eval, a value with headroom works:

```
run_in_background: true
timeout: 5400000
```

Should the runner still be stopped at its limit, nothing needs restarting from scratch. Resume is idempotent, so launching the same command again continues the run from where it ended.